About eight seconds passed, in testing, between emptying an NVIDIA OpenShell sandbox's network rules and the supervisor picking up the empty policy. That hot-reloading `UpdateConfig` call is the first action taken on a running sandbox that must be halted. Next, `StopSandbox` ends the worker and its tools, and only after that does the Claude Managed Agents session receive `user.interrupt`, sent with the operator's API credential. Network and sandbox come first since interrupting a session does not by itself stop it. This sequence follows the recording of a stop by `agentpolicy stop` in the openshell-policy reference (anthropics/claude-quickstarts).